**Longer chat replies and wordier agent messages: one model, two habits**

If both a chat feature and a tool-using agent became wordier after a model change, two separate defaults of Claude Opus 5 may explain it. Answers shown to users run longer by default than earlier Opus models gave. Agent messages often grow for a different reason, which is the model's readiness to narrate and to state its next action before taking it. A developer who wants less text addresses each habit in the prompt, asking for concise answers and describing how the agent should communicate during a task.